A connection, in Claude Tag (Claude working in Slack channels on Team and Enterprise plans), is a tool connected on the Claude Tag admin page. It is Claude Tag's own sign-in, shared by the workspace or by a channel, and every action taken through it is recorded under Claude Tag's name for audit and revocation. A connector is a different thing: a tool on one user's own claude.ai account, private to that user and used in their one-to-one direct messages with Claude Tag.